**What does the ZDR label on the Messages API cover?**

*Reading up on Claude Platform terms out of curiosity. The Messages API is tagged with "ZDR". What does that stand for, and is it unconditional?*

ZDR is short for zero data retention, and the Claude Messages API is listed as eligible for it. The eligibility concerns standard API calls for generating Claude responses, the kind in which you send `messages` and receive an `assistant` reply. It comes with one stated exception: restrictions apply to Covered Models. The accurate summary therefore has two parts. Standard generation calls on the Messages API are ZDR eligible, and that eligibility is subject to the restrictions on Covered Models.